During code review, Elena notices that a junior colleague's reporting tool handles exactly two outcomes when it fetches members' spending caps: success and one named failure. Anything else crashes the tool without a message.

The tool calls List Effective Spend Limits in the Claude API, `GET /v1/organizations/spend_limits/effective`, an endpoint for Claude Enterprise organizations only (Claude Console organizations are not supported). The colleague handled the endpoint's own error, `organization_type_not_supported`, which arrives with HTTP status 400 as the value of `error.details.error_code`. That is the only endpoint-specific code, but it is not the only possible failure. Like any Claude API method, this endpoint can also return the general HTTP errors.

Elena asks for three branches: parse `data` on HTTP 200, report `organization_type_not_supported` by name when that code appears, and add a fallback that records the status and body of any other error response.